# Operator briefing: the Claude apps gateway and self-hosted runner in Claude Code 2.1.334

Claude Code 2.1.334 brought several changes for people who run the Claude apps gateway or a self-hosted runner.

**Checking a config file.** A gateway config file can be checked without starting the gateway:

```bash
claude gateway --config <file> --check config
```

Startup itself also became more informative. A gateway start now reports a bad managed policy before it connects to Postgres. The gateway also warns at startup when a managed MCP server holds a `${...}` placeholder that Claude Code would send as written.

**Quieter logs.** The release reduced the number of warnings logged when Postgres or an upstream is down. A client that disconnects before the reply starts produces no warning at all. The audit rows of some refused requests now include the model; the change covers some refused requests, not all of them.

**Pricing overrides.** The gateway's `pricing.overrides` gained three keys: `cache_write_5m`, `cache_write_1h` and `long_prompt`. They match the camelCase keys added to `modelPricing` in the same version, which are `cacheWrite5m`, `cacheWrite1h` and, for Haiku 5.5, `longPrompt`. The old keys still work, so existing pricing configuration does not have to be rewritten.

**Runner health pages.** The orchestrator of the self-hosted runner received a new option, `--health-host 127.0.0.1`, which applies to its health and metrics pages.